Months later, someone on a team running a Claude-powered library-recommendation service asks why a certain rule entered the prompt. The home-made tuning script kept only diffs, with no reasons attached.

Eval hill-climbing keeps the reasoning. Its analyzer, a subagent limited to the train split (the cases open for reading), starts from the scores and uses them to choose which transcripts to open. The method is up to it: sorting by the target metric, diffing low scorers against high scorers, correlating across metrics, or spotting cases stuck flat across rounds. It returns a proposed change along with a short rationale that cites the specific traces motivating it. That rationale is saved to `vN/change.md` for the round. Anyone asking about the rule later can open that file and follow the citations to the recommendation transcripts that prompted it.